**How Claude comes to know a user's role and coding style**

A user's job, preferred way of communicating and working, technical preferences, coding style, professional context, and the details of current projects are the things Claude aims to retain from chats, because this work-related context makes collaboration better. They appear in the user's memory summary or in a project summary. The feature that gathers them is Claude's legacy memory, an older experience still running in a few Team and Enterprise organizations.